Crossword solvers tap for a clue explanation and the app calls the Claude API. Its developer, testing for speed, crossed out a larger model and a higher effort level after guessing from list prices that each explanation would cost too much.

That guess is premature. A measured latency search, which compares many changes on an eval, does count a larger model or a higher effort level as a paid lever, meaning a change that may cost more. Their cost per task, however, is known only once they have run. The search handles this inside its sweep of model x effort x thinking, where each mix of the three settings is a configuration. Those configurations go into the quick first pass, which uses a subset of the eval's tasks, and each is judged on the cost measured there. The developer restores both candidates and lets that measured cost decide.